**A reviewer flagged my PHP code for a generous `maxTokens`, saying it burns Claude API output quota even on short replies. Is that fair?**

The reviewer is mistaken. The Claude API's output tokens per minute (OTPM) limit applies in real time and counts only tokens that the model generates. If a reply runs to 300 tokens, 300 tokens count toward OTPM, however high the ceiling on the request was. A larger value has no rate limit downside, so there's no need to shrink it for the sake of OTPM.

This holds in every SDK language. The parameter is `max_tokens`, written `maxTokens` in PHP and Java and `MaxTokens` in C# and Go.